Someone who wants Trepp's commercial real estate (CRE), commercial mortgage-backed securities (CMBS), CRE collateralized loan obligation (CRE CLO) and Lending information inside an AI workflow can find a connector for that purpose on the Claude marketplace. The connector delivers Trepp's data together with its analytics and market intelligence. Trepp provides it under the name TreppMCP.